**Usage and Cost Analytics API: usage per user profile**

The Usage and Cost Analytics API reports usage for each user profile. In Linked billing, a feature of Claude Platform OAuth (beta), every customer has a user profile in the app's organization, so the API lets an app's back end read each customer's usage. Its figures cover two kinds of request: those the app's organization pays for and those the customer pays for. The Claude Console counts requests in the same way.